A freight booking startup maintains a hand-written loop that decides whether to execute each custom tool call from its agent. The loop branches on allowed, pending and refused calls, and the team would like to delete it.

For Claude Managed Agents (beta), recent SDK releases include this logic. The tool runners in Python SDK 2.16.0, TypeScript SDK 1.16.0 and Go SDK 2.17.0, and in later versions of each, act on every custom tool call's permission outcome for you. That outcome is the `evaluated_permission` value: `allow`, `ask` or `deny`. Environment workers in those same versions handle it as well.

Version matters here, because older tool runners and environment workers can run denied calls. The team should update to the latest SDK version before setting a policy on a custom tool. One piece of code stays: the application still sends the confirmation for any `ask` call.